**Hi! I'm writing the handler for the fan-out tool in the orchestration mode example. Should I expect objects with IDs, priorities and so on for each job?**

Expect plain strings. The `Workflow` tool in Anthropic's Python orchestration mode example for the Claude API has one property, `subtasks`, and it is required:

```python
"input_schema": {
    "type": "object",
    "properties": {
        "subtasks": {
            "type": "array",
            "items": {"type": "string"},
            "description": "Independent subtask prompts to run as parallel agents",
        }
    },
    "required": ["subtasks"],
},
```

Every string in the array is a prompt for one independent subtask. Each prompt runs as its own agent in parallel with the others, and the results are collected afterward. The schema defines no other fields.